The Qt5 dependencies guide (`qt-dependencies.md`) is a Linux troubleshooting file in the video-sdk skill of the partner-built Zoom plugin, which lives in Anthropic's knowledge-work-plugins GitHub repository. It opens with a warning marked critical for anyone working with the Zoom Video SDK on Linux: the Zoom SDK requires the specific Qt5 libraries that come bundled with the SDK. The guide tells developers not to install system Qt5.